**Routine 6, the weather report, in the On-Call Kit**

The weather report is routine 6 in `templates/routines.md`, a template file in the On-Call Kit (GitHub repository anthropics/oncall-kit). Routines there are scheduled or standing instructions that a human pastes into a team channel for Claude. This one is opt-in, and its heading carries a condition:

```
## 6 · Weather report (opt-in — read the cost paragraph first)
```

The cost paragraph sits near the top of the same file, under "What this costs (read once)", and a team is expected to read it before pasting the routine.